**`anthropic.Anthropic()` in the Claude Cookbook RAG guide**

`anthropic.Anthropic` is the class in the `anthropic` Python library that creates a client for interacting with Claude. The Claude Cookbook guide "Retrieval augmented generation," published July 2, 2024, constructs it like this:

```python
import os
import anthropic

client = anthropic.Anthropic(
    # This is the default and can be omitted
    api_key=os.getenv("ANTHROPIC_API_KEY"),
)
```

Here `os.getenv` fetches the key from the `ANTHROPIC_API_KEY` environment variable and passes it as `api_key`. Because the client uses that variable by default, the argument is optional.